**An old timestamp on a busy trace export**

Lena maintains an internal dashboard and has wired a "last activity" column to the `updated_at` value of her organization's Claude API trace export. The column shows a date from last month even though spans reach the collector every day.

She is reading the wrong field. On a telemetry destination in the Claude API (beta), which is a registered OpenTelemetry endpoint, `updated_at` is the time of the last change to the destination's configuration or state. Changes to `delivery_health`, the object that holds the most recent delivery results, don't change it.

An old `updated_at` only tells Lena that no such change has been recorded since then. For activity, her column should read `delivery_health.traces.last_success_at`. She can keep `updated_at`, a date-time value, in a separate column that tracks changes such as an edited endpoint or a move to the `disabled` state.